**Running your own functions when Claude Code events happen**

Suppose you want Claude Code to call JavaScript or TypeScript functions whenever something happens in a session, such as Claude being about to use a tool. The file containing those functions is called the hooks module, and a plugin that has such an entry file is called a mod. You don't have to author it by hand: Claude can write the mod from a request made inside a Claude Code session. Writing it yourself is the other option. Claude Code v2.1.287 or later is required.